**ID-JAG request in MCP Enterprise-Managed Authorization**

An ID-JAG (Identity Assertion JWT Authorization Grant) is the token that a Model Context Protocol (MCP) client requests from the enterprise identity provider (IdP) under the Enterprise-Managed Authorization extension. The request is a Token Exchange, as defined in RFC 8693, and it goes to the IdP's token endpoint. Two of its parameters describe what is wanted and for whom:

* `requested_token_type`: `urn:ietf:params:oauth:token-type:id-jag`
* `audience`: the issuer identifier of the MCP Authorization Server

The client bases the request on the Identity Assertion (OpenID ID Token or SAML assertion) saved at login.